**Q: I'm new to plugins. I assumed a WebSocket server would be declared with "type": "websocket". Is that how it works in Claude Code?**

No, the type value is `"ws"`. The plugin-dev toolkit's reference on MCP (Model Context Protocol) server types configures a WebSocket server in a Claude Code plugin with `"type": "ws"` and a `wss://` URL. Authentication goes in `headers`. Here is its authenticated example, where the URL is only an example address:

```json
{
  "realtime": {
    "type": "ws",
    "url": "wss://mcp.example.com/ws",
    "headers": {
      "Authorization": "Bearer ${TOKEN}",
      "X-Client-ID": "${CLIENT_ID}"
    }
  }
}
```

The basic form leaves out `headers` and keeps just `type` and `url`. The WebSocket type provides real-time bidirectional communication, and the reference calls it best for streaming and low-latency applications.